To split a transaction, assign it, categorize it or leave a comment on it from within Claude, a Pliant user can turn to the same tool that maintains suppliers, projects, categories and VAT rates. That tool is the Pliant connector in the Claude marketplace, where these abilities are listed as the Transactions and Accounting features of the corporate card and spend management platform.